**The Zoom Contact Center UI won't open at all in my iOS app. I'm guessing a bad credential or something skipped at startup. Is that where to look?**

That guess matches the fast decision tree in the Contact Center iOS runbook, part of the partner-built Zoom plugin in anthropics/knowledge-work-plugins. For a UI that does not open, it points to an invalid `entryId` or `apiKey`, or to a missing init/listener sequence. On the credential side, `entryId` serves chat, video and ZVA entry points, while `apiKey` serves scheduled callback and campaign/tag use cases. On the sequence side, the runbook expects the SDK context to be initialized early and listeners registered before actions.